# Code Review: A Python Summary of Federation Rule Creation Activities

This Python function summarizes `platform_federation_rule_created` activities from the Claude API endpoint GET `/v1/compliance/activities`. Each such activity records a new OIDC federation rule, which lets tokens from an external identity provider authenticate as some target.

```python
def summarize(a):
    return a["target_id"], a["oauth_scope"].split(" "), a["workspace_id"]
```

**Comment 1: `target_id` is not always there.** It holds the tagged ID of a service account, such as "svac_...", and is absent when `target_type` is "user" or "oauth_app". A user rule finds its target by token-claim lookup instead of a fixed ID, and `target_lookup_attr`, present only for "user", names the rule attribute whose value resolves that user. An OAuth app rule names its app in `oauth_app_id` (such as "clid_..."), present only for "oauth_app".

**Comment 2: the scope string can be empty.** `oauth_scope` lists, separated by spaces, the OAuth scopes that tokens minted through the rule carry, for example "workspace:inference" or "org:admin". An "oauth_app" rule issues no tokens, so its value is empty, and `"".split(" ")` returns `[""]`. Calling `split()` with no argument returns an empty list.

**Comment 3: `workspace_id` can understate the rule's reach.** It is optional and gives the workspace the rule references, if one was set. It may appear together with `applies_to_all_workspaces`, which takes precedence and makes the rule cover every workspace in the organization.

```python
def summarize(a):
    kind = a["target_type"]
    if kind == "user":
        target = a.get("target_lookup_attr")
    elif kind == "oauth_app":
        target = a.get("oauth_app_id")
    else:
        target = a.get("target_id")

    if a["applies_to_all_workspaces"]:
        reach = "every workspace"
    else:
        reach = a.get("workspace_id")

    return kind, target, a["oauth_scope"].split(), reach
```